# Design note: a setup script for Claude telemetry destinations

**Goal.** One shell script registers our OpenTelemetry collector as a telemetry destination (an endpoint that receives the organization's spans) on the Claude API, records the result, and can later be adapted to Claude Platform on AWS.

**The call.** The script wraps this curl command:

```bash
curl https://api.anthropic.com/v1/organizations/telemetry_destinations \
    -H 'Content-Type: application/json' \
    -H 'anthropic-version: 2026-10-21' \
    -H "Authorization: Bearer $ANTHROPIC_API_KEY" \
    -d '{"endpoint_url": "https://gateway.example.com", "workspaces": {"type": "all"}}'
```

**Success check.** The script treats HTTP 200 with `"type": "telemetry_destination"` as success. It then reads `state.type`, because `state` arrives as an object, and a freshly created destination reports `{"type": "enabled"}`.

**What we record.** The response has these top-level fields, grouped here by purpose:

- Identity: `id` (in the form `tdst_...`), `type`, `display_name`
- Timestamps: `created_at`, `updated_at`
- Configuration: `endpoint_url`, `header_names`, `traces`, `workspaces`
- Status: `state`, `delivery_health`

The script saves `id` and `endpoint_url`. It skips the call when an `id` is already saved, since an organization is limited to 10 destinations, disabled ones included.

**Portability.** The URL and the credential flags live in variables, apart from the body. The Claude API, Claude Platform on AWS, and Google Cloud (Anthropic managed) share the JSON body and the version header, and they differ in URL and authentication. The AWS branch needs one more slot, because that request sends `anthropic-workspace-id: $ANTHROPIC_AWS_WORKSPACE_ID` next to `Content-Type: application/json` and `anthropic-version: 2026-10-21`.